The Internal help contact section is where a Primary Owner or Owner of a Claude Team or Enterprise organization names the person or team members should ask about access, seats, and managed features. In that section, they enter an address in Email, which is allowed to be a shared inbox. They can add a person's or team's name in Name (optional), then click "Save changes." No confirmation email goes out, so the address should be checked before saving.